**Q: Our API tokens expire quickly, so a fixed header won't do. How can a Claude Code plugin send its MCP server a fresh one?**

Set the `headersHelper` field in the server entry to a script. The plugin-dev toolkit's mcp-integration authentication reference gives this pattern for tokens that change or expire (placeholder URL):

```json
{
  "api": {
    "type": "sse",
    "url": "https://api.example.com",
    "headersHelper": "${CLAUDE_PLUGIN_ROOT}/scripts/get-headers.sh"
  }
}
```

The script fetches a fresh token and prints the headers as a JSON object. In this example, `get-fresh-token-from-somewhere` stands in for your own command:

```bash
#!/bin/bash
TOKEN=$(get-fresh-token-from-somewhere)

cat <<EOF
{
  "Authorization": "Bearer $TOKEN",
  "X-Timestamp": "$(date -Iseconds)"
}
EOF
```